Errors in a Claude Managed Agents (beta) session lead to different status events. After a transient error the session retries by itself and emits `session.status_rescheduled`, whereas an unrecoverable error ends it with `session.status_terminated`, the event that archiving also produces. Active processing is reported as `session.status_running`. An agent that has completed its task and awaits input emits `session.status_idle`, where the reason for stopping is in `stop_reason` (`stopReason` in Java and PHP, `StopReason` in C# and Go).